While reviewing a Python worker for a running-club training planner, a developer notices something odd. The agent's saved notes live under `/mnt/memory/<store-name>/`, outside `/workspace`, and file tools are supposed to stay within the working directory. He starts drafting code that lists every notes folder by hand.

That code is unnecessary. In self-hosted Claude Managed Agents, `AgentToolContext` limits `read`, `write`, `edit`, `glob` and `grep` to the working directory plus `allowed_roots`, and blocks `write` and `edit` under `read_only_roots`. `EnvironmentWorker`, the SDK class that polls for work and executes tools, adds the session's memory store directories to these lists itself. A memory store is content that Anthropic keeps and copies into the sandbox for the session. The lists bind only the file tools, and `bash` is not constrained by them. Memory stores also need a Linux or macOS host with a writable `/mnt/memory`.